**When to run the DNS checks for self-hosted Claude Managed Agents**

A sandbox pod that starts normally may still reach cluster DNS through a network policy, and it could then send data out in lookups. Operators of self-hosted Claude Managed Agents on Kubernetes should therefore test DNS themselves on two occasions: during installation, and after any policy change. The DNS checks to use are described in the documentation shipped in the release archive. They are needed because the sandboxes' startup checks don't always detect this access.